**Q: Background sessions randomly failed with `Could not resolve authentication method`. Was that ever fixed?**

Claude Code v2.1.174 fixed spurious errors of that kind. The supervisor, which starts and restarts the processes behind agent view's background sessions, began supplying a fresh credential snapshot to pre-warmed workers. In the same release, background sessions stopped inheriting gateway endpoint variables such as `ANTHROPIC_BASE_URL` from the shell that launched the supervisor.

Gateway users should also know about v2.1.203. From that version, a gateway `ANTHROPIC_BASE_URL` exported in the dispatching shell reached sessions dispatched from it into that same directory when the supervisor shared that gateway environment. Agent view (`claude agents`) is in research preview.